**Got plain Python functions I want Claude to call. Shortest way to wire them up?**

Use the tool runner in the Anthropic Python SDK, found under `client.beta`. Decorate each function with `@beta_tool`, imported from `anthropic`, which makes it a runnable tool and derives the input schema from its signature. Pass the functions as `tools`, then call `.until_done()` to get the final message:

```python
import json

import anthropic
from anthropic import beta_tool

client = anthropic.Anthropic()


@beta_tool
def list_calendar_events(date: str) -> str:
    """List all calendar events on a given date.

    Args:
        date: Date in YYYY-MM-DD format.
    """
    return json.dumps({"events": []})


final_message = client.beta.messages.tool_runner(
    model="claude-opus-5-6",
    max_tokens=1024,
    tools=[list_calendar_events],
    messages=[{"role": "user", "content": "What is on March 30, 2026?"}],
).until_done()
```

The answer is in the text blocks of `final_message.content`.